**Why Claude knows its role at the first question**

When a user's opening question reaches a chatbot built with Claude on Amazon Bedrock, Claude has already been told who to be. A question such as "How do I host a Postgres database?" is therefore read from within the assigned role, for example that of an AWS support specialist. The reason is ordering: whatever the developer supplies as the system prompt, through the `system` parameter of `converse`, is handled ahead of every user message in the conversation.